When a job for Claude involves working on files rather than only computing numbers, it helps to know which Python packages will be importable. On the Claude API's server-side sandbox, python-pptx, python-docx, pdfplumber, pypdf, pillow, xlsxwriter and openpyxl are all in place before any code runs. They are the file processing libraries pre-installed in the container of the code execution tool, which cannot install other packages at runtime because it has no internet access.